Before recommending community-built legal skills, a setup interview has to learn who it is talking to and which integrations work. In anthropics/claude-for-legal, two questions cover this ahead of any practice-profile questions: "Who's using this?" and "What's connected?" Together they make up Part 0 of the `cold-start-interview` skill in the `legal-builder-hub` plugin. Ahead of them sits a short opening line, which offers help finding and installing skills that other lawyers have built and shared, then asks, "First, what kind of lawyer are you?"